**Q: Claude Docs is only for paid plans, right? And does an admin have to switch it on?**

No, the Free plan has it too. Claude Docs, the feature for writing shared documents with Claude, is available on Free, Pro, Max, Ultra, Team, and Enterprise plans, and it's on by default.

Enterprise is the one exception on timing. On Enterprise plans, Claude Docs turns on by default on October 15, 2026. An Enterprise owner who wants it before that date can turn it on in Organization settings > Artifacts. On Free, Pro, Max, Ultra, and Team plans, nobody has to enable it first.